**Does it matter what I call my MCP tools? I was going to go with `calculate`.**

It does matter. In the Model Context Protocol (MCP), a tool's `name` field identifies it uniquely inside the server's namespace, and it acts as the primary key when the tool is executed. A client's `tools/call` request refers to the tool by that exact string.

The name should follow a clear pattern. For a tool that does math, `calculator_arithmetic` is the better choice over a bare `calculate`. A weather tool named `weather_current` follows the same style. If you want a friendlier label for users to read, such as "Calculator", put it in the separate `title` field.